Moving failures are what a cost-reduction search should anticipate when it lowers the effort level of a Claude app and reruns the eval. Reduced effort does not break one fixed set of cases. The cases that fail change from run to run, because shallower thinking fails wherever the margin is thin. A list of failed cases from one low-effort run therefore does not identify the cases that will fail in the next run.